**Moving an async agent's traffic into bulk submission**

A team whose Claude agent reports long jobs with `status: "running"` may want to submit many of its conversations together. Those requests have to stay outside the batch. Any Messages API request that carries the wait tool, or whose `tool_result` blocks include a `status` field, finishes as `errored` when batched, and no 400 error is returned for it. The reason is a limit of batch processing, which doesn't support async tools.